# HTTP verbs behind the user and workspace administration methods

The Anthropic TypeScript SDK exposes organization administration as beta methods under `client.beta.organization`, and each method corresponds to one HTTP request under /v1/organizations/. The user and workspace resources show how method names map to verbs. In the signatures that follow, `{ ...params }` is the request parameters object.

POST does three kinds of work. It creates: `client.beta.organization.workspaces.create({ ...params })` is POST /v1/organizations/workspaces and returns a `BetaWorkspace`. It modifies: `client.beta.organization.workspaces.update(workspaceID, { ...params })` is POST /v1/organizations/workspaces/{workspace_id}. The same verb, rather than PUT or PATCH, carries the `update` methods for users, workspace rate limits, workspace members, workspace service accounts, compliance settings, the IP allowlist and Google project data controls.

POST also triggers actions that are named in the last segment of the path. `client.beta.organization.users.signOut(userID, { ...params })` posts to /v1/organizations/users/{user_id}/sign_out, signs the user out and returns a `BetaOrganizationUser`. `client.beta.organization.workspaces.archive(workspaceID, { ...params })` posts to /v1/organizations/workspaces/{workspace_id}/archive and returns a `BetaWorkspace`.

GET reads. `client.beta.organization.workspaces.retrieve(workspaceID, { ...params })` fetches one `BetaWorkspace` from /v1/organizations/workspaces/{workspace_id}, and `client.beta.organization.workspaces.list({ ...params })` fetches a `BetaWorkspacesPage` from /v1/organizations/workspaces.

DELETE is where users and workspaces differ. A user is removed from the organization with `client.beta.organization.users.remove(userID)`, which sends DELETE /v1/organizations/users/{user_id} and returns `UserRemoveResponse`; this is a separate method from `signOut`. The `client.beta.organization.workspaces` resource has no delete method. Its five methods are create, retrieve, update, list and archive.